`DeleteClip` is the Zoom Clips API operation that deletes a clip, and the deletion is a soft delete. The Clips reference in the partner-built Zoom plugin for Claude lists it as the one operation under the Single tag. It uses the DELETE method on the path of an individual clip:

```
DELETE /clips/{clipId}
```